A random-zero sphygmomanometer removes possible observer bias from blood pressure readings, and Holter tapes are frequently read by automated systems presumed to be free of such bias. These cases illustrate observations for which blinding may be judged unnecessary, a judgment the protocol should explain. A different case, where blinding would be desirable yet cannot be done, calls for discussing why and what follows from it. Both rules belong to Section 6.3 of the NIH-FDA Phase 2 and 3 protocol template in Anthropic's anthropics/healthcare GitHub repository.